**Q: After adding a batch tool I expected two tool calls side by side in my message log, but there's only one. Did Claude drop a calculation?**

A single call is the expected result, so look inside it. Take the example from the Claude Academy course "Claude with Amazon Bedrock", which asks for March 12th, 2025 + 50 days and also + 100 days. With the batch tool implemented, the message log shows one call to `batch_tool` instead of two separate tool calls. That one call contains both date calculations as sub-invocations, which are the entries in its `invocations` array, each with a tool `name` and an `arguments` string.

Bundling them this way effectively parallelizes the operations. The handler function runs each invocation and returns the collected results together.